# Migration plan: moving a Go worker from Amazon Bedrock to Claude Platform on AWS

Both the old and the new target of this worker run on AWS, but the Anthropic Go SDK reaches them through separate packages. Amazon Bedrock is served by `github.com/anthropics/anthropic-sdk-go/v2/bedrock`. Claude Platform on AWS is served by `github.com/anthropics/anthropic-sdk-go/v2/aws` and is available in beta.

**Step 1: identify the current Bedrock endpoint.** The function in the setup code reveals it.

| Function found | Bedrock endpoint in use |
|---|---|
| `bedrock.NewMantleClient` | `bedrock-mantle`, which streams over SSE |
| `bedrock.WithLoadDefaultConfig(ctx)` | `bedrock-runtime`, for the `InvokeModel` API |
| `bedrock.WithConfig(cfg)` | `bedrock-runtime`, for the `InvokeModel` API |

Record the answer so that a rollback restores the function that matches the endpoint.

**Step 2: add the new import under an alias.** If the worker also imports the AWS SDK package `github.com/aws/aws-sdk-go-v2/aws`, the two packages would collide on the name `aws`. The `anthropicaws` alias keeps them apart:

```go
import anthropicaws "github.com/anthropics/anthropic-sdk-go/v2/aws"
```

**Step 3: construct the new client.** Create an `anthropicaws.ClientConfig` value and pass it as `cfg` to `anthropicaws.NewClient(ctx, cfg)`.

**Step 4: supply the workspace.** Either fill in `WorkspaceID` on that config or export `ANTHROPIC_AWS_WORKSPACE_ID` in the worker's environment.

**Step 5: get sign-off on the release stage.** Tell the approver that Go SDK support for Claude Platform on AWS is in beta.

**Step 6: remove the `bedrock` import** once no code path calls Amazon Bedrock. A worker that keeps Bedrock as a second target retains the import, because the `aws` package is the one for Claude Platform on AWS and `bedrock` is the one for Bedrock.